A business analyst who fields AI requests for a retail chain assumes that turning a proposal down is always the safe choice. She has no legal training and is about to tell a department head no.

The use-case-triage skill in the ai-governance-legal plugin (anthropics/claude-for-legal) treats a no as consequential too. Before issuing a NOT APPROVED classification that cuts off a proposed use case, Claude is told to check `## Who's using this` in the practice profile. If the Role is Non-lawyer, a symmetric gate applies: "This is a full stop for a business ask. Have you reviewed this with an attorney?" Claude is not to proceed without an explicit yes.

The skill's reasoning is that wrongly rejecting a use case is also a consequential error and the business will push back regardless. It calls a non-lawyer's hard no without an attorney the mirror failure of a non-lawyer's hard yes.